**The OTLP exporter's place in Anthropic SDK tracing**

OTLP exporters carry the Anthropic SDK's OpenTelemetry spans from your application to an observability platform. The SDK only emits spans inside your application, and sending them out is the exporter's work. Take the console exporter that printed spans during setup, swap in an OTLP exporter, and point it at your platform. OpenTelemetry's own docs describe the setup for each language: Python, TypeScript, .NET, Go, Java, PHP, Ruby and Rust.